# How to Confirm PKCE Support Before an MCP Client Authorizes

An attacker who gets hold of the authorization code in an authorization response can try to redeem it for an access token. Under the Model Context Protocol (MCP) authorization specification, version 2026-07-28, clients counter this with PKCE. The client creates a secret verifier-challenge pair, so that only the original requestor can trade the code for tokens, which helps prevent code interception and injection attacks. MCP clients MUST implement PKCE according to OAuth 2.1 Section 7.5.2, and they MUST verify support for it before authorization goes ahead.

**Step 1. Read the authorization server's metadata.** Neither OAuth 2.1 nor PKCE defines a way to discover PKCE support, so MCP clients MUST rely on metadata.

**Step 2. Look for `code_challenge_methods_supported`.** This plain Python check assumes that the metadata has been parsed into a dictionary:

```python
def require_pkce(metadata):
    if "code_challenge_methods_supported" not in metadata:
        raise RuntimeError("PKCE support not verified; refusing to proceed")
```

**Step 3. Stop if the field is missing.** In OAuth 2.0 Authorization Server Metadata, its absence means that the server does not support PKCE, and the client MUST refuse to proceed.

**Step 4. Run the same check for OpenID Connect Discovery 1.0.** OpenID Provider Metadata does not define the field, though OpenID providers commonly include it. The client MUST still verify that it is present and MUST refuse to proceed without it. Authorization servers that offer this form of discovery MUST include the field for MCP compatibility.

**Step 5. Choose the challenge method.** A client that is technically capable MUST use `S256`, as OAuth 2.1 Section 4.1.1 requires.